**Reviewing a teammate's Inference hooks PR: is saving only the action enough?**

*His AI security server, the HTTPS service Anthropic calls for allow or deny verdicts in our Claude Enterprise organization, writes "allow" or "deny" to storage and drops everything else. Something feels missing before production.*

The missing piece is `reference_id`. A production server should save every verdict it returns together with that verdict's `reference_id`. The value matters later: Anthropic records each denial in the Activity Feed as an `inference_hooks_request_denied` compliance activity, and that activity carries the `reference_id` your server sent back. If the stored verdict has the same value beside it, you can match the denial to your own record. While you're reviewing, check that the records are keyed on the `webhook-id` header too.